Nothing has changed in a museum ticketing assistant's tool list for a year. The list is long, covering exhibitions, memberships, group bookings and refunds, and it goes out unaltered on thousands of Claude API requests. The developer is thinking of shortening the tool descriptions just to save money.

A large but fixed tool list is the case where prompt caching is the right choice on Claude Platform. The developer caches the stable definitions once, and later requests reuse that cached prefix, the unchanging opening portion of the prompt, across thousands of calls. The descriptions can stay as they are.

Two limits apply. Writing to the cache carries a 25 percent markup over base input pricing, which pays back on the second request that hits the cache. Caching also reduces cost only, since the definitions still count as tokens in the context window.